**Our Go service gets `thread_unsupported_request` surfaced as an error. I assumed the helper swallowed all thread errors?**

It doesn't. The SDK helper for message threads (beta on the Claude Messages API, header `message-threads-2026-08-12`) lets both `thread_unsupported_request` and `thread_fingerprint_mismatch` reach your code.

For `thread_unsupported_request`, you can have the helper carry on without the `thread` parameter. In Go, create it with `UnsupportedRequestBehavior` set to `BetaMessageThreadUnsupportedRequestBehaviorContinueUnthreaded`. The equivalents elsewhere are:

- Python: `unsupported_request_behavior` set to `continue_unthreaded`
- Ruby: `unsupported_request_behavior` set to `:continue_unthreaded`
- TypeScript and PHP: `unsupportedRequestBehavior` set to `continue_unthreaded`
- Java: `unsupportedRequestBehavior` set to `CONTINUE_UNTHREADED`
- C#: `UnsupportedRequestBehavior` set to `ContinueUnthreaded`

You still handle `thread_fingerprint_mismatch` yourself.